**Q: My MCP widget renders as a blank rectangle. The console shows no errors, so it can't be a security-policy block, can it?**

It can, and it is the first thing to check. According to the `build-mcp-app` skill in Anthropic's `mcp-server-dev` plugin, CSP violations are the #1 reason MCP app widgets silently fail, and the symptom is the one you describe: a blank rectangle with no error in the main console. CSP is the content security policy that restricts what the widget's iframe may load, and external origins are blocked by default. To debug it, open the iframe's own devtools console rather than the main one. The skill's `references/iframe-sandbox.md` file covers the CSP and sandbox constraints.